# A planning conversation: which deployments can use server-side fallback?

*Two engineers are reviewing a coding assistant that streams answers from several Claude models.*

**Priya:** Some of our requests end in a refusal. What does server-side fallback do about those?

**Tomás:** The API takes the refused request, tries it on a different model, and returns a single response. All of that is one API call from our side.

**Priya:** We run Opus for reviews and Sonnet for quick questions. Are both covered?

**Tomás:** It depends on the version. For Opus, the supported IDs are `claude-opus-5`, `claude-opus-5-5` and `claude-opus-5-6`. For Sonnet there are two, `claude-sonnet-5-5` and `claude-sonnet-5-6`.

**Priya:** And the other families?

**Tomás:** Fable has three: `claude-fable-5`, `claude-fable-5-1` and `claude-fable-5-2`. Mythos has `claude-mythos-5-1` and `claude-mythos-5-2`. That makes ten models in total.

**Priya:** Part of our traffic goes through Google Cloud.

**Tomás:** The supported platforms are the Claude API and Claude Models on Google Cloud (Anthropic managed). The feature has beta status on each of them, and the beta header is `server-side-fallback-2026-07-01`.

**Priya:** Our interface prints a model name under every answer. Does that still work?

**Tomás:** It needs attention. In a stream, the second model can step in after some text has already reached the user, so one model may begin an answer and another may continue it. Anything that labels or logs the author has to watch for that handover, which shows up as a content block of type `fallback`.

**Priya:** So no request will be refused anymore?

**Tomás:** A refusal can still happen. If the stop reason comes back as `refusal`, no model answered, and we discard the text.